Devon owns a gym and has a nagging feeling that he paid his equipment repairer twice, once early in the month and again about three weeks later. His month-end check flagged nothing, so he asks whether the books are clean.

Under the month-end-prep skill in Anthropic's Small Business plugin, that result does not settle the question. The duplicate scan looks for repeats posted within 5 calendar days, and the skill calls this window "a filter, not a guarantee." It catches the same charge keyed twice without drowning the owner in recurring weekly bills, but a real double payment three weeks apart slips through.

The skill therefore tells Claude to say what was scanned ("repeats within 5 days"). For a vendor the owner is suspicious about, like Devon's repairer, Claude is to widen the window rather than call it clean.